**`future_timestamp` and `units_conflict`**

`future_timestamp` and `units_conflict` are integrity flags that can appear on any tab of the dataset built by Claude for Manufacturing's data-consolidate skill. `future_timestamp` marks a created, last-modified or transaction date that is later than the run time, and it makes the `as_of` value of the originating source system untrusted. Due, promised and delivery dates are excluded from that test. `units_conflict` marks a key that carries two units; when it fires, no total is computed across those units and no conversion is made.